**We haven't chosen a cloud yet. Can I pick a model now that won't rule one out for compaction with preserved thinking?**

Choose Claude Opus 5.5, Claude Sonnet 5.5 or Claude Haiku 5.5. These three support the beta feature, which keeps thinking blocks valid in turns kept after an API-written summary, on every listed platform: the Claude API, Claude Models on Google Cloud (Google managed), Microsoft Foundry (hosted on Anthropic and hosted on Azure), Amazon Bedrock and Claude Platform on AWS. You call it through the Messages API with the `compact-2026-09-04` beta header. One limit applies to Claude Sonnet 5.5 and Claude Haiku 5.5: the `block_binding` setting, which controls handling of mismatched thinking blocks, works only with `thinking: {"type": "adaptive"}`.